**I've been going through the tool list for the Squarespace plugin in the Claude marketplace. I count just two for orders. Do I have that right?**

Yes, two is the correct count. The Squarespace plugin for Claude lists `squarespace_get_order` and `squarespace_query_orders` as its order tools. Products and contacts each have create and update tools in the list, such as `squarespace_update_product` and `squarespace_create_contact`, but no tool with a create or update name is listed for orders. That matches how the plugin is described for people already selling on Squarespace, where the order feature is stated as "See your latest orders."